Ravi logs only HTTP status numbers, so when his attempt to change his organization's accepted network addresses fails with `403`, he cycles through different keys without success.

The Replace IP Allowlist endpoint of the Claude API, `POST /v1/organizations/ip_allowlist`, puts a more specific reason in the response body at `error.details.error_code`. Ravi should log that field. When he does, it reads `ip_allowlist_changes_disabled`. This 403 code means Anthropic sets the organization's IP allowlist, so only Anthropic support can change it, and his next step is to contact them.

His handler should also allow for the general HTTP errors, which any method can return in addition to the endpoint's own codes. The IP Allowlist API is in beta for Claude Enterprise and Claude Console organizations and requires the header `anthropic-beta: admin-ip-allowlist-2026-10-22`.